**Following command changes in the Compliance API**

Creating, deleting or replacing a command each leaves its own kind of entry in the Claude Compliance API activity feed. An entry may identify the command by `command_id` and `command_name`, though both fields are optional and may be null. The matching types are `claude_command_created`, `claude_command_deleted` and `claude_command_replaced`. Because `activity_types[]` is an array parameter, one request can ask for all of them:

```
GET /v1/compliance/activities?activity_types[]=claude_command_created&activity_types[]=claude_command_deleted&activity_types[]=claude_command_replaced
```